"The key doesn't work," says a support ticket, and Farid, who runs the help desk for a consultancy, cannot tell which key is meant. His company sends Claude Code traffic through a shared server, and several secrets are in play.

A rollout of an LLM gateway for Claude Code involves three different credentials:

- The **provider credential** is configured on the gateway, which forwards it to the upstream provider. It never appears in client commands.
- The **gateway administrative credential** is held by the administrator, if the gateway product issues one for its admin or test interface. Its placeholder is `<gateway-key>`.
- The **developer key** is issued by the gateway to each developer. Its placeholder is `<developer-key>`.

The rollout's checkpoints name the credentials by placeholder, so that someone like Farid can tell which one is at fault when something fails.